**Zoom Tasks comment scopes**

`tasks:read:comments` is the Zoom granular OAuth scope for "Get a task's comments", and it is the only plural name among the three Tasks comment scopes. `tasks:write:comment` covers "Add a comment to task", while `tasks:delete:comment` covers "Delete a task's comment". Appending `:admin` gives the other listed form of each one. The mapping comes from the granular scopes reference in the partner-built Zoom plugin for Claude, part of anthropics/knowledge-work-plugins.